Claude Tag, an AI agent that works in Slack, spread organically across Carvana, according to Anthropic's case study of the online car retailer. Teams that had a successful investigation shared it in open Slack channels. Colleagues on other teams could then see how Claude Tag worked and identify additional use cases for it.